**A saved plan is only a list of pending changes, isn't it? Why would it need protecting when I use the Anthropic Terraform provider?**

It holds more than the changes. A saved plan records the value of every variable that isn't ephemeral, and that includes a variable carrying a secret into a write-only argument. Those arguments have names ending in `_wo`, such as the ones on vault credentials.

Declare each variable that supplies a write-only argument with `ephemeral = true`:

```hcl
variable "vault_secret" {
  ephemeral = true
}
```

Beyond that, handle saved plans as secrets, along with any state or plan artifacts that your CI system keeps.